**How to find the Zoom Phone endpoints for setting up a common area**

The Zoom plugin, a partner-built Claude plugin in Anthropic's knowledge-work-plugins repository, keeps an endpoint inventory for Zoom Phone in `skills/rest-api/references/phone.md`. One of its resources is the common area, which is identified by a `commonAreaId` and can carry calling plans, phone numbers and a PIN code. All paths below sit under the base URL `https://api.zoom.us/v2`, and the name in parentheses is the operation ID.

**Create and inspect.** Send POST to `/phone/common_areas` to add a common area (`addCommonArea`), and send GET to the same path to list them (`listCommonAreas`). For one common area, use `/phone/common_areas/{commonAreaId}` with GET (`getACommonArea`), PATCH (`updateCommonArea`) or DELETE (`deleteCommonArea`).

**Apply a template.** POST `/phone/common_areas/template_id/{templateId}` applies a template to common areas (`ApplyTemplatetoCommonAreas`).

**Attach plans and numbers.** Each kind of assignment has a POST that assigns and a DELETE that unassigns:

```http
POST   /phone/common_areas/{commonAreaId}/calling_plans
DELETE /phone/common_areas/{commonAreaId}/calling_plans/{type}
POST   /phone/common_areas/{commonAreaId}/phone_numbers
DELETE /phone/common_areas/{commonAreaId}/phone_numbers/{phoneNumberId}
```

In that order, the operation IDs are `assignCallingPlansToCommonArea`, `unassignCallingPlansFromCommonArea`, `assignPhoneNumbersToCommonArea` and `unassignPhoneNumbersFromCommonArea`.

**Change the PIN.** PATCH `/phone/common_areas/{commonAreaId}/pin_code` updates the PIN code (`UpdateCommonAreaPinCode`).

**Handle activation codes.** Generate them with POST `/phone/common_areas/activation_code`, which is singular (`Generateactivationcodesforcommonareas`). List them with GET `/phone/common_areas/activation_codes`, which is plural (`listActivationCodes`).

The inventory is meant for discovering endpoints, and it sends readers to `../examples/` for orchestration patterns. Scope names are defined per operation, so check the Zoom API Hub operation page for the exact scopes before implementing.